The Model Context Protocol (MCP) is an open standard, created by Anthropic, that AI applications use to connect to tools and data. MCP servers once ran only locally, for example on a user's laptop. Developers can now also build and host remote MCP servers, which communicate with AI apps over the internet. A remote server gives models access to internet-hosted tools and data, and Claude's custom connectors are built on this kind of server.